**Q: I'm on a Mac with Claude Code's sandbox turned on. I want Claude to start my dev server on a port and then run Playwright against it. Which settings should I be looking at?**

Two macOS keys under `sandbox.network` apply. For the dev server, `sandbox.network.allowLocalBinding` lets sandboxed commands listen on network ports and connect to localhost. For Playwright, `sandbox.network.allowMachLookup` lets sandboxed tools reach their XPC services on macOS. The iOS Simulator is another tool that this second key serves.

Put them wherever suits you, since both are valid in any Claude Code settings file: `~/.claude/settings.json` (user), `.claude/settings.json` (project), `.claude/settings.local.json` (local), or managed settings deployed by your organization.